**`MemorySyncInterval` in Go, beside its Python and TypeScript forms**

`MemorySyncInterval` takes a Go duration that sets how often `EnvironmentWorker` may reconcile memory stores in a self-hosted Claude Managed Agents (beta) sandbox. Python's `memory_sync_interval` counts seconds, and TypeScript's `memorySyncIntervalMs` counts milliseconds. All three default to 15 s and have a 5 s minimum. A smaller value narrows the window in which memory files are stale and raises the number of memory-store requests. Ten seconds looks like this in each SDK:

```text
Go:          MemorySyncInterval: 10 * time.Second
Python:      memory_sync_interval=10
TypeScript:  memorySyncIntervalMs: 10_000
```